Plan for an access step if an agent you built with Managed Agents, or an app you built with the Messages API, must use a Model Context Protocol (MCP) server that sits in your private network. The capability is in research preview on Claude Platform, and you get in by requesting access to the preview. What you are requesting is MCP tunnels, the feature whose connections start inside your network so that no inbound firewall rules are needed.